**Code review: a Ruby error handler for the Claude API**

The submitted handler surrounds a Claude API call made with the Ruby SDK:

```ruby
begin
  # Claude API call
rescue Anthropic::RateLimitError
  # back off and retry
rescue StandardError => e
  # look for "not found" in e.message
end
```

**Wrong namespace.** The Ruby SDK keeps its exception classes under `Anthropic::Errors`. The rate limit class is `Anthropic::Errors::RateLimitError`; the bare `Anthropic::RateLimitError` should be replaced. The PHP SDK has a dedicated namespace as well, where the equivalent is `Anthropic\Core\Exceptions\RateLimitException`.

**String matching.** The second clause decides what happened by searching the message text. The SDK already raises a distinct class for each HTTP status, and handlers should always rely on that class. A 404 arrives as `NotFoundError`.

**Suggested rewrite**, running from specific classes to the status base class:

```ruby
begin
  # Claude API call
rescue Anthropic::Errors::NotFoundError
  # 404
rescue Anthropic::Errors::RateLimitError
  # 429: back off and retry
rescue Anthropic::Errors::APIStatusError
  # any other error status
end
```

**Classes available for further clauses**, all in `Anthropic::Errors`: `BadRequestError` (400), `AuthenticationError` (401), `PermissionDeniedError` (403), `UnprocessableEntityError` (422), `InternalServerError` (500 and above) and `APIConnectionError` (network failure). The base classes are `APIStatusError` and `APIError`. A PHP version of the rewrite would end the same way, catching `NotFoundException`, then `RateLimitException`, then `APIStatusException`.